**Q: Does anything in my MCP server's protected resource metadata affect the Claude Managed Agents grant flow, or is it all in the authorization server?**

It affects the flow in two ways. With workload authorization grants (beta, by request), Anthropic posts a JWT identifying the agent to your token endpoint, and the protected resource metadata shapes that request.

First, it decides the destination. When it lists several authorization servers, Anthropic uses the first, so put the one that verifies grants at the top.

Second, it supplies the value of the `resource` parameter, for example `https://mcp.example.com/mcp`. Your authorization server must confirm that this value identifies an MCP server this particular customer is allowed to use before it issues a token.